**Q: Why does grant-rfp-writer ask about cash flow when an award is paid on a reimbursement basis?**

On a reimbursement-basis award, the organization carries the costs first and is repaid afterward. The grant-rfp-writer skill in Anthropic's small-business plugin gives these awards their own specific cash-flow question during the go/no-go, the step where it decides whether a bid should be pursued at all. According to the skill, floating six months of costs has broken small nonprofits that won such awards. The question belongs to the skill's broader warning against winning something the organization cannot deliver, and it is asked before the decision to bid, when a no-bid is still possible.